Quartr, in its plugin listing in the Claude marketplace, calls itself "the first-party data layer for institutional finance." The listing describes what Quartr offers as everything that public companies say and publish, and it makes two claims about the form of that material: it is structured for AI, and it is delivered in real time. These descriptions are Quartr's own.